**Must I hold the `tool_result` until the job completes?**

*I learned Claude tool use as: get the tool call, finish the work, send the result. With a long test run, that means sitting idle. Is that still the only way?*

With async tools, on a model that supports them, you can answer as soon as the work starts. Your loop launches the job in the background and returns a running result. That is a `tool_result` block with the call's `tool_use_id`, a short `content` message, and `"status": "running"`. In Python:

```python
{
    "type": "tool_result",
    "tool_use_id": tool_use_id,
    "content": "Started the tests of api. They are still running.",
    "status": "running",
}
```

The real output goes to the Messages API later, in a final result that carries the same `tool_use_id`.